Motion Creative Analytics, the Claude marketplace plugin that connects Claude to a user's Meta ad data, provides 14 tools. In the order that its marketplace page lists them, the tools are:

```
get_auth_context
get_creative_insights
get_demographic_breakdown
get_workspace_brand
get_workspace_competitors
search_brands
get_brand_by_domain
get_inspo_brand_context
get_inspo_creatives
get_creative_summary
get_creative_transcript
get_glossary_values
get_reports
submit_feedback
```

The list opens with `get_auth_context` and closes with `submit_feedback`.